The `unit-economics` command in the private-equity plugin of Anthropic's `anthropics/financial-services` repository accepts either a company name or a path to data as its argument. Its front matter declares the hint:

```yaml
argument-hint: "[company name or path to data]"
```

The body of the command covers both the case where an argument is given and the case where it is missing:

```markdown
If a company or file is provided, use it. Otherwise ask the user for the target and available data.
```

Claude is therefore told to work from a supplied company or file, and to ask for the target and available data when neither is given.